Two kinds of organization are excluded from removing Plugin installation settings over Anthropic's API: Claude Platform organizations, also called Claude Console organizations, and organizations with HIPAA readiness enabled. Access is limited to Claude Enterprise organizations. The restriction belongs to the Plugins API as a whole, so it covers the Remove Plugin Installation Setting endpoint along with the rest of that API.